While filling in a model dropdown for a grant-writing assistant, a developer copies the nine models she used on the Claude API. The new deployment runs on Claude Platform on AWS, and writers expect Claude to keep building on its reasoning as a proposal grows.

Her list needs trimming. Preserved thinking determines whether Claude can use thinking blocks sent back from earlier turns, and Claude Platform on AWS offers it on seven models: Claude Fable 5.2, Claude Fable 5.1, Claude Opus 5.6, Claude Opus 5.5, Claude Sonnet 5.6, Claude Sonnet 5.5, and Claude Haiku 5.5. No Claude Mythos model is listed, so Claude Mythos 5.2 and Claude Mythos 5.1 are the two entries to remove.

The seven are identical for the Messages API and Managed Agents, and the feature is always on in both. One dropdown can therefore serve the chat view and a background drafting agent.